**Continuing sign-in in the browser when the account broker fails**

A third-party (3P) deployment of Claude Desktop that uses the `broker` sign-in flow can let sign-in carry on in the browser if the operating system's account broker is absent or doesn't work. Before enabling this, the administrator registers redirect URIs for the broker flow and for the browser flow, and keeps `resource` without a value. The option became available in `inferenceIdpOidc` and `inferenceGatewayOidc` on 2026-12-15, with v19.28495.1. It is enabled by giving `browserFallback` the value `true`.